Placing a response that missed its schema at the end of the conversation causes its tool calls to execute. This applies to the TypeScript and PHP versions of the Claude SDK tool runner, the beta helper that runs tools and tracks conversation state. You can recognize such a response on models later than Claude 5.5 by its stop reason, `schema_enforcement_failed`. The calls that can append it as the last message are `pushMessages()` and `setMessagesParams()`, so omit the failed turn from whatever you pass to them.